An esports platform logged sign-offs for several controls, yet today's results show none. The Security posture daily check (Claude Platform Compliance API) often rates a `null` `attestation` as Expected, depending on the newest `attested`, `changed`, or `renewed` activity:

- `control_failed`: `status` is `failed`, one the automatic check gives, or `not_attested` from the end date (`review_date`, UTC) on. Act once when `status` leaves `failed` from that date on.
- `completed`: `status` is neither `not_attested` nor `failed` with a `null` `current_value`. The exception is an activity later than your first run whose first comparison shows `failed` with a `current_value`; flag that at once.
- `accepted_risk`: `status` is `passed`, `matches_profile`, or `exceeds_baseline`. Store a placeholder, a stand-in record.

Where no other rule fits, the attestation was most likely cleared: that is Look into, so store a placeholder and flag for review once.